**Getting a spreadsheet when Excel isn't open**

A developer is setting up an automated reconciliation job for her company's accounting team. The accountants want their results as an Excel file, yet the job runs in a session where no one has Excel open.

The `xlsx-author` skill in the GL Reconciler plugin for Claude fits this case. According to the plugin's marketplace listing, it produces a .xlsx file on disk instead of driving a live Excel workbook. The listing calls this "headless", meaning the file is written without working through an open application.

The intended setting is stated directly: `xlsx-author` is "for managed-agent sessions with no open Office app." If the developer's job runs as a managed-agent session, no Office app is open in which to drive a live workbook, so the skill writes the .xlsx file to disk. That file is what she can hand to the accountants.